**Q: How do I create a cloud environment that has pandas and numpy installed but can only reach my own API host?**

Send this body to the Claude API's beta Create Environment endpoint, `POST /v1/environments`:

```json
{
  "name": "python-data-analysis",
  "config": {
    "type": "cloud",
    "networking": {
      "type": "limited",
      "allow_package_managers": true,
      "allowed_hosts": ["api.example.com"]
    },
    "packages": {
      "pip": ["pandas", "numpy"]
    }
  },
  "description": "Python environment with data-analysis packages."
}
```

`allowed_hosts` lists the domains the container can reach, and `packages.pip` lists the Python packages to install. Watch `allow_package_managers`: it defaults to `false` on creation, yet it must be `true` when `packages` are specified under `limited` networking. That flag also permits outbound access to public package registries such as PyPI and npm, so the container can reach those registries in addition to `api.example.com`.